**Is there something in PHP that keeps the conversation with Claude going through tool calls, so I can drop my `while` loop?**

Yes: the Anthropic PHP SDK has a tool runner, in beta, which runs tools when Claude calls them and returns the results automatically. Create an `Anthropic\Client`, call `toolRunner` on `$client->beta->messages` with named arguments, and walk the result with `foreach`. Here `$getWeather` and `$calculateSum` are your `BetaRunnableTool` objects, and the model is Claude Opus 5.6:

```php
use Anthropic\Beta\Messages\BetaTextBlock;
use Anthropic\Client;
use Anthropic\Messages\Model;

$client = new Client();

$runner = $client->beta->messages->toolRunner(
    maxTokens: 1024,
    messages: [['role' => 'user', 'content' => 'Weather in Rome, plus 9 + 16?']],
    model: Model::CLAUDE_OPUS_5_6,
    tools: [$getWeather, $calculateSum],
);

foreach ($runner as $message) {
    foreach ($message->content as $block) {
        if ($block instanceof BetaTextBlock) {
            echo $block->text, "\n";
        }
    }
}
```

The runner continues until Claude replies without a tool use, or until `maxIterations` is reached if you set it.